When a Messages API request to Claude Haiku 5.5 does not choose how much cost to trade for intelligence, the model runs at `medium`. Setting a different value such as `high` is therefore a change from the baseline on this model. The control being described is the effort level, and `medium` is its default for Claude Haiku 5.5.